**Inbox rules under sensitivity label blocking**

An inbox rule that Claude creates applies to email arriving later, including email with a Microsoft Purview label that the organization has blocked through sensitivity label blocking (beta, Enterprise plans). Such a rule can move or copy the email, mark it as read, or set its category or importance. It can't forward, redirect, or delete email. When Claude tries to read the email, label blocking still applies.